After a week of edits, a freelance developer building a recipe-summary tool on Claude cannot say whether today's wording beats Monday's. He changed several things along the way and never measured any of them.

Claude Academy's "Claude with Amazon Bedrock" course gives him a five-step cycle for prompt engineering, the practice of improving a prompt to get more reliable, higher-quality output:

1. Set a goal.
2. Write an initial prompt.
3. Evaluate it.
4. Apply a prompt engineering technique.
5. Re-evaluate to verify that performance is better.

Steps 4 and 5 repeat as the prompt is refined. For the recipe tool, he states what a good summary must do, evaluates his first prompt, and then alternates between applying a technique and evaluating again. Each re-evaluation tells him whether the latest change actually helped.